A new hire on a university's security team notices that responding to one incident means logging into several separate tools and repeating the same manual steps each time. He asks a colleague whether there is a category of product built for this problem.

There is. Security Orchestration, Automation, and Response platforms, known as SOAR, address exactly this. As Anthropic's Zero Trust for AI agents guide describes them, today's SOAR platforms let security teams integrate and coordinate separate security tools, automate repetitive tasks, and streamline incident and threat response workflows. For the new hire, that means the tools he jumps between can be coordinated, and the steps he repeats by hand can be automated. The guide presents SOAR as the current generation and names Agentic SOAR as the next.